**Why doesn't `manifest_version` match what I wrote in my plugin manifest?**

*One plugin says `"v1.4.0"` and comes back without the v. Another says `"latest"` and comes back null. Bug?*

Both results are intended. On a plugin version in the Claude Plugins API (Claude Enterprise only), `manifest_version` is the manifest's `version` normalized for display. One leading `v` or `V` is removed first. What remains is returned only if it is 1 to 64 characters long, starts with a digit, and contains nothing but ASCII letters, digits, `.`, `+`, and `-`. Anything else yields `null`. That's why `"v1.4.0"` is returned as `"1.4.0"`, while `"latest"`, which starts with a letter, is returned as `null`.